The `zoom-general` skill, a cross-product reference in the partner-built Zoom plugin in Anthropic's `anthropics/knowledge-work-plugins` repository, contains a table titled "SDK vs REST Routing Matrix (Hard Stop)". One row covers a developer who wants to embed a Zoom meeting in an app's UI. The correct path for that request is the `zoom-meeting-sdk` skill, and the route to avoid is a REST-only `join_url` flow. A guardrail under the table adds that when the user asks for SDK embed or join behavior, the work should stay in the SDK path.